**The `Unavailable` exception in commerce-agents**

`Unavailable` is what a backend in Anthropic's commerce-agents repository raises when `add_to_cart` names a variant that exists but cannot be bought. Its message contains ids only: what is out, and which sibling variants (other variants of the same product family) are in stock. The executor relays that message, and nothing is written. The retail, travel and telecom examples handle out-of-stock variants this way. For things the store does not sell at all, the tools are different: `NotOffered` and the `enable_*` switches.